**Q: I set Web search to Always ask, and I have a scheduled task in the Claude tab. Will the run sit there waiting for my approval?**

No. In Claude Desktop on third-party (3P), when a scheduled task in the Claude tab runs on its schedule in **Auto**, the app declines a call to a web tool that you set to **Always ask**, and the run continues without that step.

This behavior is for the case where the user chose **Always ask**, the setting that normally makes Claude ask before each call to the tool, and the admin's configuration didn't require it. It holds for both Web Search and Web Fetch.